A title shaped as `<type>(<scope>): <subject>` puts the kind of change first, the area it touches in parentheses, and a short subject after the colon, as in `fix(api): use environment variable for API key`. This pattern is known as conventional commit format. Contributors to Claude Cookbooks apply it in two places: to each commit message and to the title of the pull request. Both rules are written in CONTRIBUTING.md in the anthropics/claude-cookbooks repository on GitHub.